Some messages to a school district's procurement assistant ask about a single vendor quote. Others ask it to compare three hundred bids. The developer has enabled dynamic workflows in Claude Managed Agents, which let the agent run many agents in phases in the background, and he is about to write a keyword router that decides which requests deserve the big treatment.

That instruction has a home in the agent's system prompt: a line there tells the agent when to start a workflow run. The wording below is only an illustration for this product:

```
system: "You help staff review vendor bids. Start a workflow run when a request covers hundreds of bids or many sources."
multiagent: {type: "multiagent_20261001", workflows: {type: "enabled"}}
```

`system` is a top-level field of the agent on `POST /v1/agents`. Passing it to `sessions.create()` as a top-level field is the wrong place for it.